**Q: I've been avoiding archiving my Claude Managed Agents sessions because I assumed it wipes them, and I sometimes want to look back at what the agent did. Am I right to hold off?**

No, archiving doesn't erase anything you would want to review. When you archive a Claude Managed Agents session, environment, or agent, the record, its configuration, and its event history are all kept for audit. Anyone who has the resource's ID can still retrieve it later.

What changes is that any live container is torn down, the resource no longer counts against workspace quotas, and it disappears from default list views. Since an archived session won't show up in those lists, hold on to its ID (`session.id` in the Python SDK) if you expect to revisit the run.